**Can OpenTelemetry API tracing for Claude be enabled programmatically, or is it UI only?**

*I'd prefer not to click through screens for something we'll want to repeat.*

You have both routes. API tracing, where the Claude API itself emits the spans, is turned on by adding a destination, and you can add that destination in the Claude Console or with the Admin API. Whichever you choose, the Admin permission is required.

Confirm your platform first. API tracing is supported on three: the Claude API, Claude Platform on AWS, and Claude Models on Google Cloud (Anthropic managed). It is separate from SDK tracing, which is configured in application code by installing the Anthropic SDK and registering a tracer provider.